**Try again** is the button to click after being blocked by an organization's IP allowlist (beta) and moving to a listed network, such as the office network or VPN. Where the button is absent, reload the page. Another route is to ask an admin or owner who is on a listed network to add your address. In Claude Enterprise, as opposed to Claude Platform, that person must be an owner or primary owner.